Two agents are planned for a concert ticketing service. The first summarizes fan comments gathered from public forums, which anyone can write. The second issues refunds and depends on a payment key. The developer wants to be sure that access granted for the comment summarizer never extends to the refund side.

Both run on Claude Managed Agents (beta) through Claude Models on Google Cloud (Anthropic managed). The right layout is two Google Cloud projects: one for the summarizer workload, and one for the refund workload together with its vault, the Managed Agents store that holds credentials such as the payment key.

Splitting them into two workspaces within a shared project would not be enough. Google Cloud IAM governs access on this platform, and any IAM role takes effect across all workspaces in its project. Vaults and workloads with different trust levels therefore need separate projects.